**Choosing a daily, weekly or monthly spend cap**

A spend limit in the Claude API is measured per day, per week, or per month, written as `"daily"`, `"weekly"`, or `"monthly"`. Claude Console organizations have a narrower case, since their `organization` and `workspace` limits run monthly. The window is selected with `period`, a body parameter that the beta Set Spend Limit method (`POST /v1/organizations/spend_limits`) marks as optional and that, together with the scope, identifies which limit a request writes.